**Briefing sheet: preparing for a call with Anthropic sales about the Claude API**

**Our position today.** We run a logistics assistant on the Scale tier. Scale carries the highest standard rate limits and is intended for production workloads, above Start (entry-level) and Build (growing applications). There is no fourth standard tier to move into, and going past Scale's limits means talking to sales. Like every standard tier, Scale pays the published model prices.

**How to open the conversation.** Either email sales@anthropic.com or contact sales from the Claude Console.

**What an enterprise arrangement can cover.**

| Item | Our question |
| --- | --- |
| Custom rate limits | Can limits cover our seasonal peak? |
| Volume discounts | Does our monthly usage qualify? |
| Dedicated support | What would it include for us? |
| Custom terms | Which terms can be adapted? |

**Expectations to set internally.** Volume discounts might be available to high-volume users, and each is negotiated case by case, so our forecast stays at list price until something is agreed. High-volume agent applications are a case that the enterprise sales team handles with custom pricing arrangements. The university group that we partner with can ask separately about academic and research discounts, which also might be available.

**One platform caveat.** The infrastructure team has proposed running our Claude Managed Agents sessions on a partner-operated cloud. Amazon Bedrock is the only such platform that offers Managed Agents. On Bedrock, AWS bills the sessions and Anthropic's published Managed Agents rates do not apply, so figures built from those rates cannot describe a Bedrock deployment.